"Reliable calls" is the first group of lessons in the Claude Academy course "Tool use with the Messages API". It contains two lessons. The opening one is "Creating tools that Claude picks", and the one after it is "Strict tool use: Stop rejecting your own calls". The group titled "Parallel and streamed tool calls" comes next in the course.